`client.Beta.Organization.Users.SignOut` is the beta method in the Anthropic Go SDK that signs out an organization user. Its arguments are a `context.Context`, the user ID as a string, and an `anthropic.BetaOrganizationUserSignOutParams` struct. The call goes out as POST /v1/organizations/users/{user_id}/sign_out. What comes back is the pair `(*anthropic.BetaOrganizationUser, error)`, the same user type that `Get` and `Update` on this service return.

```go
client.Beta.Organization.Users.SignOut(ctx context.Context, userID string, body anthropic.BetaOrganizationUserSignOutParams) (*anthropic.BetaOrganizationUser, error)
```